**Q: I'm pointing an Agent SDK session at a folder I didn't write and don't trust. How do I make it ignore that folder's config, and does that guarantee nothing from the folder executes?**

Pass `settingSources: ["user"]` in TypeScript or `setting_sources=["user"]` in Python. The session then skips the working directory's settings, hooks, and `.mcp.json` servers.

That isn't a guarantee that nothing from the folder executes. User-level hooks and MCP servers of the account that runs the process still run in the working directory. Watch for relative paths in particular: a user-level hook whose command is `./check.sh` runs the untrusted directory's own `check.sh`. Passing `settingSources: []` skips the user-level hooks and MCP servers too. Claude can still act in the directory either way, so also apply isolation technologies.